Manufacturing/Industrial is one of the common model types covered in Task 2 (Financial Modeling) of the initiating-coverage skill in Anthropic's anthropics/financial-services repository. Its special considerations are production capacity utilization, raw material costs and pricing, a gross margin bridge (volume/price/mix/cost), CapEx-heavy models (CapEx meaning capital expenditure), and working capital cycles.